**Seeing invisible characters in Claude Code output**

Invisible characters in a reply from Claude or in the output of a command can be made visible in Claude Code v2.1.326 or later. They then appear as codes, for example `<U+200B>`. The switch is the environment variable `CLAUDE_CODE_SHOW_HIDDEN_CHARACTERS`: `1` turns the codes on, and `0` keeps the characters hidden from view.

```powershell
$env:CLAUDE_CODE_SHOW_HIDDEN_CHARACTERS = "1"
claude
```